Ten companies that could buy from the user, each paired with who to talk to there: that is the result promised by one component of the Meerko plugin on the Claude marketplace. The input is the user's own website. Meerko's listing words it as "From your website, find 10 companies that could buy from you and who to talk to at each." The component is called first-customers, and it uses the Meerko MCP (Model Context Protocol) server.